When a Zoom app needs to invite someone as a new contact in Team Chat, the scope it looks for does not contain the word "invitation". The Zoom plugin in Anthropic's knowledge-work-plugins repository records the pairing in its reference of granular OAuth scopes, which matches Zoom API endpoints to scope strings. For the endpoint named "Send new contact invitation" it lists:

```
team_chat:write:contact_information
team_chat:write:contact_information:admin
```